More than 70M people, along with 95% of the Fortune 100, make video, images and audio on one platform that offers over 80 generative media models. Those figures come from Anthropic's case study of Runway, the company behind the platform. Some of the models are built by Runway itself, and users can work with them in the app, through the API or through MCP. Runway is a builder of foundational AI for creation, serving creative teams, developers and robotics.